At the end of the day, a test engineer exits Claude Code and selects `Exit and stop tasks` while a large bug sweep is half finished. The next morning he opens a brand-new session, asks Claude to continue, and watches everything start from zero.

The sweep was a dynamic workflow, a script that runs many subagents. With `Exit and stop tasks`, or when `Move to background and exit` isn't offered, the run stops together with the session. Claude Code keeps its saved results under that session's directory in `~/.claude/projects/`.

A fresh session has no earlier run to relaunch, so Claude starts the workflow over. To reuse the saved results, he resumes the original session from his shell:

```bash
claude --resume
```

Once it opens, he asks Claude to relaunch the workflow.